Direct access to expert researchers, who help a customer get the most out of Claude, is what one executive singled out in calling Anthropic's support exceptional. The same executive added: "Our close partnership has been instrumental in pushing output quality for our customers." These remarks come from Nhung Ho, Vice President of AI, in a testimonial on Anthropic's customer support solutions page.